A construction supplier's operations manager sends the administrator two questions about their quote-drafting agent: what did it do, and what should we change? The agent runs on Claude Managed Agents, where risk detection has flagged it.

Both answers sit inside the finding. The administrator opens the agent's findings, from **Review flagged agent** in the email or from the **Risk detection** page, and expands the one in question. **What Claude found** describes the act, which covers the first question. **What to do** recommends a fix, which covers the second.

A third part, **From the transcript**, shows the evidence, so the administrator can check the description against what happened in the session before replying.